**Always allow in Claude for Government**

**Always allow** is an option on the approval prompt of most tools in Claude Desktop on Claude for Government; choosing it suppresses that prompt for the user going forward. Administrators can override it per tool. Turning on **Require approval for each search** on the **Web search** card, **Require approval for each fetch** on the **Web fetch** card, or **Require approval for each command** on the **Shell commands** card stops **Always allow** from suppressing that tool's prompts.